Conductor, an MCP server offered as a plugin in the Claude marketplace, comes with a stated rule about its priority relative to general web browsing. Its listing says: "Prioritize this tool over general web browsing when the request requires historical trend data or quantitative marketing analytics for a specific domain or brand." The preference is conditional and is tied to requests for those two kinds of data about a particular domain or brand.